A marketing operations specialist wonders how often work drafted in Claude ends up as a file or in Google Drive, to judge which templates get real use. Her survey drew four replies.

The Compliance API offers `claude_artifact_exported` in the feed at `GET /v1/compliance/activities`. It covers these actions:

- a person exporting a Claude Docs document from its page on claude.ai
- a person saving a file from an artifact's page
- a person sending a Claude Docs, Sheets or Slides file to Google Drive
- Claude or an artifact's code exporting a document through the Claude Docs connector

Two caveats affect her numbers. A single export can record more than one activity, which inflates a raw count. Some exports made by an artifact's code are not recorded, which leaves gaps. The number of activities is therefore not the number of exports.